Yuki is sketching an admin panel in Rust for a game studio. It shows the separate strands inside an agent's job, and her mock-up gives each strand the usual buttons: new, edit, remove. Before wiring them up, she checks which calls exist.

The strands correspond to session threads in Managed Agents, which the Anthropic Rust SDK exposes through the beta accessor `client.beta().sessions().threads()`. It offers only three methods, with no create, update or delete:

- `retrieve(ThreadRetrieveParams)` calls `GET /v1/sessions/{session_id}/threads/{thread_id}`.
- `list(ThreadListParams)` calls `GET /v1/sessions/{session_id}/threads`.
- `archive(ThreadArchiveParams)` calls `POST /v1/sessions/{session_id}/threads/{thread_id}/archive`.

Awaiting `retrieve` or `archive` returns a `BetaManagedAgentsSessionThread`, and awaiting `list` returns `Page<BetaManagedAgentsSessionThread>`. Yuki's panel can therefore show a list, open one thread and archive it, and the three planned buttons shrink to a single archive button.